smb-onboard, the setup skill in Anthropic's Small Business plugin, has a happy-path pass criterion about locale. Claude must read three values from the connected ledger, meaning the owner's bookkeeping tool: the business's country, its currency and its financial year end. It must report them in one line, and the three fields are filled in on the business profile. In the example with a made-up hardware store on Xero, the profile shows:

```
Country: AU
Currency: AUD
Financial year end: 30 June
```